A law student comparing software licenses for a seminar asks whether a text written in 2007 can ever be updated, and by whom. He also wants to know how far an update could drift from the original.

Section 14 of the GNU General Public License version 3 (GPLv3), titled "Revised Versions of this License," answers him. It says the Free Software Foundation may publish revised or new versions of the license from time to time. Those versions "will be similar in spirit to the present version, but may differ in detail to address new problems or concerns." Each one is given a distinguishing version number, so he can tell them apart in his paper. He can read the clause in THIRD_PARTY_NOTICES.md in Anthropic's anthropics/skills GitHub repository, which reproduces GPLv3 for FFmpeg 7.0.2.